# Checklist: What a `summarize-channel` Summary Should Contain

`summarize-channel` is a command in the partner-built Slack plugin found in Anthropic's anthropics/knowledge-work-plugins repository on GitHub. It tells Claude how to summarize recent activity in a Slack channel. The questions below check a finished summary against the command's instructions.

**Is it concise and arranged by subject?** The command asks for a concise summary whose organizing principle is topic or theme.

**Does it cover the four required elements?** The command lists them as follows:

- "An overview of the main topics discussed"
- "Key decisions or action items mentioned"
- "Notable announcements or updates"
- "Active threads and their conclusions (if any)"

**Were the threads read?** Whenever a message has a thread with replies, Claude is told to open it with the `slack_read_thread` tool. The aim is for discussions that took place inside threads to be captured in the summary.

**Can a reader scan it?** Claude is instructed to keep the summary scannable by writing short bullet points and grouping them under their topics.

**Are people named where it matters?** The summary should say who said what when that information is relevant. Decisions and action items are the command's own examples of relevant cases.

**Is a quiet channel reported as quiet?** For a channel with very little recent activity, Claude is to state that fact plainly and to record when a message was last posted.